Estimators at a construction firm can press a button that connects another data source to the agent pricing their bid. They often press it while the agent is still busy with the drawings, and the developer must decide what the button does at that moment.

In Claude Managed Agents, changing a session's `agent.tools` or `agent.mcp_servers` with `sessions.update()` requires the status `idle`, meaning the agent has stopped working and awaits input. A `running` session has to be interrupted before the update.

Interrupting has a cost when the agent uses async tools. In that case `running` can mean that the agent is only waiting for a call, and an interrupt ends that work. The button can either hold the change until the session becomes `idle` or ask the estimator to confirm an interrupt. The arrays it eventually sends are full replacements.